An account manager for a key client spends hours gathering background from chat, tickets, docs and code before she can reply. At Deepgram, the speech-model startup, an engineer named Jake used Claude Code to build Deephive, an in-house multi-agent support system for this kind of work. A central Opus-class agent reads the problem and spawns Sonnet-class workers that run in parallel and are read-only. They pull context from Slack, DevRev, Notion, GitHub and Asana, then synthesize a diagnosis and draft internal handoffs and customer replies. Nothing is sent or changed without human approval. Deepgram supports its top accounts this way, Anthropic among them. Anthropic's case study reports root cause to pull request in hours and GPU-spec recommendations in minutes.